**Q: Are "adaptive thinking" and "extended thinking" just two names for one Claude feature? I've been using them interchangeably.**

They're two different modes, and the difference is who sets the amount of thinking. With adaptive thinking, the Claude model decides how much to think, and you steer it through the effort parameter. Extended thinking is the manual mode found on earlier models, where the control is `budget_tokens`. As examples of the adaptive kind, Claude Mythos 5, Claude Fable 5.2, Claude Opus 5.6 and Claude Sonnet 5.6 all have adaptive thinking that is always on. When you see `budget_tokens` in someone's code, it belongs to extended thinking, not to adaptive thinking.